**Plain-language requests for CrowdSec work**

For setup, a user can type "Install CrowdSec and set up the nginx bouncer", "Enroll my Kubernetes cluster in the CrowdSec Console" or "Enable the WAF/AppSec component for my web app". A move from another tool reads "Migrate my fail2ban setup to CrowdSec". For diagnosis and status there are "Why isn't CrowdSec detecting SSH brute-force attacks?" and "Check CrowdSec health and show me current metrics". All six are example prompts for a Claude marketplace plugin that takes natural-language descriptions of a need: the CrowdSec skill.